**Q: Our staff each figure out AI tools on their own, and little gets shared widely. Where does Thomson Reuters plan to take Cowork past that stage?**

Thomson Reuters CTO Joel Hron told Anthropic that the biggest untapped potential for Cowork, Anthropic's agentic product for non-technical knowledge work, is "moving from person-by-person learning to reusable internal capabilities." Until then, the company had let individuals and teams build skills organically, prove value and share within their groups. The next step he described was to systematize this through shared plugins, standard workflows for common tasks and a way to distribute "how we work" patterns across the enterprise. Hron compared it to engineering norms like code review and shared practices, with lightweight mechanisms spreading the best approaches quickly and safely.